Web fetch, the tool Claude uses to retrieve a web page in the Claude for M365 add-ins (Excel, PowerPoint, Word, Outlook), runs only with a Claude account sign-in. Web search has wider availability: it runs with a Claude account sign-in and also on certain third-party platform connections. When a call to either tool has a tool span, its input is sent to a configured custom OpenTelemetry collector.